**Q: Before I write up a glitch in the Claude Code VS Code extension, I'd like to see whether somebody has already reported it. Is there a place to look?**

Use the GitHub issues of Anthropic's `claude-code` repository:

https://github.com/anthropics/claude-code/issues

You can search that page for an existing bug, and you can file a new one there if nothing matches what you see. GitHub is a separate route from the report built into the extension, which you open by clicking `/` in the prompt box and choosing **Report a problem**, or by typing `/bug` or `/feedback`. The built-in report requires Claude Code v2.1.229 or later.